# Pre-launch checklist for a computer use integration

Use this list before releasing a Python application that gives Claude desktop control through `computer_toolset_20260801` on the Messages API and handles the tool calls itself.

**☐ The companion tools have been considered.** Claude typically works with the text editor tool and the bash tool alongside computer use. For `claude-opus-5-6`, a `client.messages.create` call can pass all three:

```python
tools = [
    {"type": "computer_toolset_20260801"},
    {"type": "text_editor_20250728", "name": "str_replace_based_edit_tool"},
    {"type": "bash_20250124", "name": "bash"},
]
```

**☐ Dispatch uses two fields.** The toolset's individual actions, called member tools, arrive as `tool_use` blocks. Route each block by its `name` in combination with its `toolset_name`, not by `name` alone.

**☐ Every block is visited, in order.** The handler loops over all `tool_use` blocks in the response and applies each block's `input` to the container or virtual machine that your application controls.

**☐ Approval happens per block.** If a person must confirm consequential actions, the check sits inside that loop, ahead of each block's execution. One response can carry several actions (a batch action), such as filling in a field and then clicking a button that submits it. A multistep action can therefore finish within one turn, before any prompt shown after the turn would appear.

**☐ Member results are labeled.** Each `tool_result` answering a member call repeats the toolset name:

```json
{
  "type": "tool_result",
  "tool_use_id": "toolu_01HqCF3nJ4Vzr8sTkPZ2wxYA",
  "toolset_name": "computer",
  "content": [{ "type": "text", "text": "OK" }]
}
```

Leaving the field out gets the result rejected. So does naming a toolset other than the one on the matching `tool_use` block.